**If I set a skill to `"off"` in `skillOverrides`, is it only hidden from the terminal menu? Could someone still type the full name and run it?**

The effect is wider than the terminal. In Claude Code, `"off"` removes the skill from the terminal's `/` menu and also from the command lists advertised to Remote Control clients and to Agent SDK callers. It is hidden from Claude as well.

Typing the full name doesn't get around it: invoking a hidden skill that way returns the `skillOverrides` error, and the skill doesn't run. Note that `skillOverrides` doesn't apply to skills from plugins installed from a marketplace, which you manage through `/plugin`.